Output token generation is a part of a Claude API call that prompt caching leaves untouched. Prompt caching works on the input side: it lets the API resume from a prefix of the prompt, which reduces processing time and cost for prompts with consistent elements. The response that comes back from a request with `cache_control` is identical to the response you would get if caching were not used at all.